`set_messages_params()` is the wrong way to change `tools` on an Anthropic Python SDK tool runner. Doing so misses the prompt cache and gives the runner no new function tool to run. A call to a tool added this way, or taken out of `tools` this way, is answered "not found", while a tool given back as its definition still runs. Unless the runner was created with `thread=False`, the definitions sent cannot change during a run, and the runner raises `AnthropicError`. Use `add_tools()` and `remove_tools()` with the `inline-tools-2026-09-15` beta.